When you have many related tasks and want them handled side by side without opening a separate session for each one yourself, you can hand them all to Claude in one continuing conversation. Claude spins up a thread per task, and the threads work as parallel cloud sessions with common repositories, instructions, and memory. This arrangement is called a project, part of the Projects feature of Claude Code, which Pro, Max, Ultra, Team, and Enterprise plans have as a public beta.